**When must I not discard Claude's request?**

*My cleanup code deletes the stored authorization request from Claude as soon as anything goes off the happy path in connector sign-up. Too aggressive?*

It is. Sign-up from a connector with Claude (beta) has three outcomes where you keep Claude's saved request:

* The email address matches an existing account that needs a login first. Ask for the login.
* Your sign-in request to `auth.claude.com` returns `access_denied`. Show your login page with a way to cancel.
* That sign-in request fails for any other reason. Offer to try again.

In each case the person can still finish connecting, and any later redirect to Claude uses the request's `redirect_uri` and `state`. Claude refuses a redirect once the request was saved more than 30 minutes earlier.